`agent-memory-2026-07-22` is the beta header that enables Memory Stores in Claude Managed Agents, which is a beta feature of Claude Platform. On memory store endpoints it takes the place of `managed-agents-2026-04-01`, the header used for agents, environments, sessions and most other Managed Agents resources. It is a replacement there and not an addition, so a memory store request carries only the memory header of the two.